**I heard Claude for Manufacturing can't get standard cost or a revision field out of Infor M3. True? Anything else to watch for?**

True, according to the plugin's ERP-scope reference. M3's item record holds no revision field, so the part revision is recorded as either the item-ID suffix or the drawing. Standard cost is not available from M3 to this plugin, so onboarding records the read order as last purchase price from purchase order lines, then a supplied cost, and puts standard cost on the gaps list. One more item needs an answer: onboarding asks what time unit the plant's work centers use to report setup and run time. Claude for Manufacturing does not cost operation times until that unit is recorded.